Someone who wants to set up comment-to-DM campaigns (where a keyword in a comment or message leads to a direct message) from their AI can find a plugin for that purpose on the Claude marketplace. Its listing covers five platforms, namely Instagram, Facebook, Threads, LinkedIn and WhatsApp. The plugin is called Chatamatic, and its page is claude.com/marketplace/plugins/chatamatic.